**Ultrareview PR mode and GitHub Enterprise Server**

PR mode is the form of ultrareview, Claude Code's research preview cloud review, in which you pass a pull request number to `/code-review ultra`. It needs a repository on `github.com`. For a repository on a GitHub Enterprise Server instance, run the command without a PR number, and ultrareview reviews your local branch instead:

```text
/code-review ultra
```